A car-rental firm runs its customer site in TypeScript and its branch-counter software in C#. Both need Claude Opus 4.6 on Amazon Bedrock to explain rental terms, and the only credential that IT provides is one token.

Both Anthropic SDKs accept a Bedrock bearer token in place of AWS credentials. In TypeScript it is the `apiKey` option:

```typescript
import AnthropicBedrock from "@anthropic-ai/bedrock-sdk";

const client = new AnthropicBedrock({ apiKey: "your-bearer-token", awsRegion: "us-west-2" });

const message = await client.messages.create({
  model: "us.anthropic.claude-opus-4-6-v1",
  max_tokens: 1024,
  messages: [{ role: "user", content: "Explain a fuel deposit." }]
});
```

C# wraps the token in a credentials object:

```csharp
using Anthropic.Bedrock;
using Anthropic.Models.Messages;

var client = new AnthropicBedrockClient(
    new AnthropicBedrockApiTokenCredentials
    {
        BearerToken = "your-bearer-token",
        Region = "us-west-2",
    }
);

var response = await client.Messages.Create(new MessageCreateParams
{
    Model = "us.anthropic.claude-opus-4-6-v1",
    MaxTokens = 1024,
    Messages = [new() { Role = Role.User, Content = "Explain a fuel deposit." }],
});
```

Models numbered 4.6 or lower don't support API version `2026-10-21` on Bedrock, so both projects pin the last major SDK version before it. For TypeScript the command is `npm install @anthropic-ai/bedrock-sdk@0`.